The authorization URL is the address at which an MCP client opens the user's browser, with `code_challenge` and `resource` attached. In the Model Context Protocol (MCP) authorization flow for HTTP-based transports, version 2026-07-28, four preparations come first. The client generates PKCE parameters, includes the `resource` parameter, applies the scope selection strategy that decides which scopes to request, and records the expected issuer of the chosen authorization server.